**Over-filtering in Claude Sonnet 5 code review**

Over-filtering describes a review in which the model finds bugs and then leaves some out because the prompt set a conservative bar. On Claude Sonnet 5 it can appear as investigation that is just as deep as before, with fewer of those investigations turning into reported findings, most noticeably for lower-severity bugs. Precision, the share of reported findings that are real, typically rises. Measured recall, the share of real bugs reported, can fall even though Claude Sonnet 5's underlying bug-finding ability has improved.